# The MCP toolset in the Claude Messages API

The MCP connector, a beta feature of the Claude Messages API, reaches remote Model Context Protocol (MCP) servers without a separate MCP client. It is available in beta on the Claude API, Claude Platform on AWS, Claude Models on Google Cloud (Anthropic managed) and Microsoft Foundry. A request describes each server in two places. The `mcp_servers` array holds connection details, and an MCP toolset (MCPToolset) in the `tools` array controls which of that server's tools are enabled and how they are configured.

Two fields are required. `type` must be `mcp_toolset`, and `mcp_server_name` must match the name of a server in `mcp_servers`. Those two alone make a complete toolset, which enables every tool on the server with default configuration:

```json
{
  "type": "mcp_toolset",
  "mcp_server_name": "google-calendar-mcp"
}
```

Four optional fields extend it:

- `default_config` is an object whose settings apply to all tools in the set.
- `configs` is an object of per-tool overrides. Each key is a tool name, and each value is a configuration object.
- `cache_control` is an object that places a prompt caching breakpoint for the toolset.
- `tools` is an array holding a pinned copy of the server's tool list. Pinning requires the `mcp-client-2026-09-15` or `mcp-client-2026-11-21` beta header.

A configuration object has the same two booleans whether it sits in `default_config` or in `configs`. `enabled` says whether the tool is on, and it defaults to `true`. `defer_loading` defaults to `false`. When it is `true`, the tool's description is not sent to the model initially, a setting used with the tool search tool, which searches across large tool sets.